**Q: Slightly nervous here. If an MCP-powered travel app has a booking tool, what stops it from booking a trip without asking me?**

Confirmation can come from two places in a multi-server Model Context Protocol (MCP) workflow. First, the AI application requests your approval where necessary before the model's actions are carried out. Second, a server can ask you directly through elicitation, the MCP mechanism that lets a server request input from the user.

In a vacation planner, for example, the model searches flights and hotels and checks the weather, then moves on to booking. When it calls the Travel Server's `bookVacation` tool, that server uses elicitation to have you confirm the booking. Steps such as `createCalendarEvent` and `sendEmail` follow, with the application asking for approval where needed.